**High-level guide with references (Agent Skills)**

"High-level guide with references" is a progressive disclosure pattern for Agent Skills, meaning that Claude loads detail only as a task calls for it. The Skill's main file, `SKILL.md`, holds YAML frontmatter and a short quick start, then links to separate files. Claude loads `FORMS.md`, `REFERENCE.md`, or `EXAMPLES.md` only when needed.

````markdown
---
name: pdf-processing
description: Extracts text and tables from PDF files, fills forms, and merges documents. Use when working with PDF files or when the user mentions PDFs, forms, or document extraction.
---

# PDF Processing

## Quick start

Extract text with pdfplumber:
```python
import pdfplumber
with pdfplumber.open("file.pdf") as pdf:
    text = pdf.pages[0].extract_text()
```

## Advanced features

**Form filling**: See [FORMS.md](FORMS.md) for complete guide
**API reference**: See [REFERENCE.md](REFERENCE.md) for all methods
**Examples**: See [EXAMPLES.md](EXAMPLES.md) for common patterns
````